Among beta participants who had expressed low trust in AI, 93% went on to take concrete action at work after using the tool. Close to half of all testers had started out very skeptical of AI, and by the end 50% were more comfortable with it than with any other chatbot. The tool was Ask Aya, built on Claude, and the figures were given by Laura Liibbe, the National Domestic Workers Alliance's Senior Director of Product.